**Q: Can I ship `inferenceGatewayAutoModeServerChecks` to our Claude Desktop devices in its own little profile, separate from the gateway config?**

Avoid that. The key, which controls whether the model provider reviews Auto mode's actions, belongs wherever the device's LLM gateway settings are held. With a managed profile that doesn't set `bootstrapUrl`, put it in the profile that already contains the gateway settings. With a bootstrap server that you host, other than a Claude apps gateway, return the key in the server's response.

Adding the key to a profile that lacks gateway settings has a side effect: the managed configuration takes effect, and Claude Desktop ignores any gateway settings made in the in-app configuration window. The change applies after each user quits and reopens Claude Desktop.